A financial planner has a client calling in an hour who holds shares in one U.S. manufacturer and is nervous about borrowing costs. The planner wants basic facts on the company, its share price, recent headlines, and the wider economic picture.

The Financial Datasets plugin for Claude, listed in the Claude marketplace, includes five tools named for company, market and macroeconomic data:

```
get_company_facts
get_stock_price
get_news
get_interest_rates
get_macro_data
```

They line up with the planner's list: company facts, the stock price, news, interest rates and macro data. The listing describes the plugin's prices as real-time and historical, and it names news and interest rates among its research data. Financial Datasets is added with "Add to Claude" at claude.com/marketplace/plugins/financial-datasets.